**Final verification steps in Agent Skill workflows**

A verification step can close an Agent Skill workflow, a sequence of steps written for Claude, and name an earlier step to resume from on failure. In the research synthesis example, incomplete citations send Claude back to Step 3, cross-referencing claims. In the PDF form filling example, a failed output check leads back to Step 2, the field mapping:

```markdown
**Step 5: Verify output**

Run: `python scripts/verify_output.py output.pdf`

If verification fails, return to Step 2.
```